Where are the agent's actual words? A developer adding a garden-planning helper to a seed retailer's site can see events arriving from the session, but needs just the sentences meant for the shopper.

In Claude Managed Agents, what the agent says comes in events whose type is `agent.message`. The text isn't a single string on the event. `event.content` holds a list of blocks, so the code walks through them, keeps those whose `block.type` is `"text"`, and reads `block.text`. With the Anthropic TypeScript SDK's beta sessions API:

```typescript
const stream = await client.beta.sessions.events.stream(session.id);
// send the user.message here, after the stream is open

for await (const event of stream) {
  if (event.type === "agent.message") {
    for (const block of event.content) {
      if (block.type === "text") {
        process.stdout.write(block.text);
      }
    }
  }
}
```

Tool calls and status changes arrive as separate event types, such as `agent.tool_use` and `session.status_idle`, so this filter passes over them.